**Q: I made my own output style for Claude Code and figured I could pick it through Remote Control like anything else. Why do I get an error?**

That route isn't supported. Claude Code doesn't allow a custom output style to be selected over Remote Control, and it applies the same rule when the request arrives in a relayed message. An attempt by either path produces this error:

```
Custom output styles can't be selected over Remote Control or from a relayed message
```

The message is about how the selection reached Claude Code, and it names custom output styles specifically. To use your style, the selection has to come some way other than those two channels.